Local first, project second, user last: that is the order in which Claude Code searches your settings files when you enable or disable a plugin from the shell without saying where. The first scope that mentions the plugin is the one used. To name the scope yourself, give `claude plugin enable` or `claude plugin disable` the `--scope` flag (short form `-s`) with one of three values, `user`, `project`, or `local`, as in `claude plugin disable formatter -s user`.